**A timeout retry that lost its second model**

Imagine a service whose main Claude API call moves refused requests to another model, while its retry handler builds a fresh request in separate code. If that fresh request goes out without fallback, a refusal comes straight back. Background workers and subagents can open the same hole. Which method gets called matters too: anything other than the beta Messages methods lies outside what the client-side fallback middleware handles, so those calls get no retry from it.